Runtime Security is a feature of Runlayer, the Claude-powered AI security and enablement platform in the Claude Marketplace. Runlayer says the feature protects a business from rogue agent actions. The examples it gives are prompt injection, exposure of credentials and PII (personally identifiable information), data exfiltration and intent drift. The description of this protection is Runlayer's own claim in its listing.